**`updated_at.gte`: a worked example of the 2-hour rule**

`updated_at.gte` for each Claude Compliance API remote session poll (`order_by=updated_at`, Claude Enterprise) should be about 2 hours before your last completed run started. If that run began at 10:00 UTC, pass roughly 08:00 UTC. A run is complete once `next_page` is `null` and its transcripts are fetched; the initial default-order listing counts as one. Avoid the newest `updated_at` you received: it can lag activity by 1 hour or more in a long turn, and one session's time can be stored after another's later time.